**`group.create_task(runner.until_done())` and `running.cancel()`**

These two lines bracket the life of the Claude Managed Agents session tool runner inside an `asyncio.TaskGroup`, which needs Python 3.11+. Between them the program awaits its own event-loop function, called `follow_session` below and written with the async client.

```python
async with asyncio.TaskGroup() as group:
    running = group.create_task(runner.until_done())
    await follow_session(client)
    running.cancel()
```

`follow_session` sends the `user.message`. It also has to reconnect to the event stream until the turn is over, since its return is what stops the runner.